**Q: I'm writing a script to check Bash commands before my Claude Code subagent runs them. I assumed the command arrives as `$1`, but how does my script actually receive it?**

Read it from standard input. Claude Code passes hook input to hook commands as JSON on stdin. For a `PreToolUse` hook, which runs before a tool call, the Bash command about to be executed is in `.tool_input.command`. Capture stdin with `cat`, then extract the field with `jq`:

```bash
INPUT=$(cat)
COMMAND=$(echo "$INPUT" | jq -er '.tool_input.command // ""') || { echo "Blocked: can't read hook input" >&2; exit 2; }
```

After these lines, `$COMMAND` holds the command text to check. If `jq` can't read the input, the `||` branch exits with code 2, which blocks the call. A missing command becomes an empty string.